Late on a Friday, Sam, a solo founder building a recipe-sharing app, loads the page where his text editor should appear and finds an empty space. He uses CKEditor 5, a rich-text editor, and has the CKEditor plugin for Claude, but is unsure whether it needs a special command.

Its listing describes using it by asking: Sam asks Claude for help with any CKEditor task, and the plugin guides the process. One suggested prompt fits his problem: "Troubleshoot my CKEditor integration — the editor isn't rendering". The other suggested prompts show the range of requests it takes: "Add CKEditor 5 to my React app", "Set up CKEditor with premium features in my Next.js project" and "Configure the CKEditor toolbar with image upload and markdown support". Once the editor displays, the last of these covers adding image upload for recipe photos.